**Design note: a labeling service that runs with thinking off**

**Context.** A Python service labels support tickets through the Claude Messages API. It was built and tested without thinking, the reasoning that Claude does before answering. Code in that state is a valid reason to keep thinking off until it can be retested. The other valid reason is a measurement showing that a short task remains too slow at `low` effort.

**Calls.** The service uses two models, each with its own `thinking.type` value. Both require `high` effort or lower.

```python
client = anthropic.Anthropic()

def label(model, thinking_type, prompt):
    response = client.messages.create(
        model=model,
        max_tokens=1024,
        thinking={"type": thinking_type},
        messages=[{"role": "user", "content": prompt}],
    )
    for block in response.content:
        if block.type == "text":
            print(block.text)

prompt = "Label as billing, bug, or feature request: I was charged twice."
label("claude-haiku-5-5", "disabled", prompt)
label("claude-sonnet-5-5", "between_tools", prompt)
```

**Model choice.** Besides those two, thinking can be turned off on `claude-opus-5`, `claude-sonnet-5`, `claude-haiku-4-5-20251001`, `claude-opus-4-8`, `claude-opus-4-7`, `claude-opus-4-6`, `claude-sonnet-4-6` and `claude-opus-4-5-20251101`. Claude Sonnet 5.6 is absent because it always thinks. A migration to Claude Sonnet 5.6 would drop the thinking-off setting and start at `low` effort.

**Platform choice.** Turning off thinking is stable on the Claude API, Claude Platform on AWS, Microsoft Foundry, Amazon Bedrock including bedrock-runtime, and both the Anthropic managed and Google managed forms of Claude Models on Google Cloud. It is also eligible for zero data retention, subject to the restrictions on Covered Models.